**`handleMeetingStarted`**

`handleMeetingStarted` responds to the `meeting.started` webhook in the partner-built Zoom plugin's meeting-events example (anthropics/knowledge-work-plugins). It creates the meeting's entry in the in-memory `meetingState` map from `payload.object`, storing `topic`, `host_id` and `start_time`, an empty `participants` array and the status `in_progress`. A commented-out line shows an optional call to `getMeetingDetails`, the example's Zoom REST API function, for additional context.

```javascript
const { object } = payload;

meetingState.set(meetingId, {
  topic: object.topic,
  host_id: object.host_id,
  start_time: object.start_time,
  participants: [],
  status: 'in_progress'
});
```